A hobbyist building a home weather dashboard finds a stranger's server online that offers Claude both tools and skills. It looks handy, and he asks himself whether checking it once today settles the matter.

Anthropic's November 24, 2026 announcement of Skills over MCP, the beta feature that lets an MCP server deliver its own skills alongside its tools, carries a warning for this case: "A server can change its skills at any time, and a skill can direct Claude to run code, so use servers you trust." The warning gives two reasons. The skills he reads today may differ later, because the server can change them whenever it likes. A skill can also direct Claude to run code. His decision rests on whether he trusts the server itself.